**Tool search catalog limit in the Claude Agent SDK**

Tool search in the Claude Agent SDK supports a catalog of at most 10,000 tools. The feature lets an agent work with hundreds or thousands of tools by searching the catalog and loading only the definitions it needs, instead of placing every definition in the context window upfront. Plan the size of your tool catalog with that 10,000-tool maximum in mind.